Model choice in Claude, among Fable, Opus, Sonnet and Haiku, sets how much capability is available for a task. Capability here means the knowledge, reasoning and judgment that Claude brings to the work. A user can give the chosen model context and can steer it, but the model's overall knowledge base and capabilities are already set and stay as they are.